**Connectors for engagement survey analysis: Gusto, Google Drive, Slack**

Gusto, Google Drive, and Slack are the suggested connectors for engagement survey analysis in Claude Cowork. A connector lets Claude work directly with one of your tools, and you add one for each tool you want Claude to use. Gusto pulls headcount and team structure so themes break down by org, tenure, and manager. Slack, which is marked optional, reads the open-ended responses dropped in the survey channel. You control permissions and access.